An analyst at a retail chain notices that his Claude agent's first requests are small, and then one request balloons right after the agent pulls transaction histories. Most of those fields have nothing to do with his question.

This is the cost that Programmatic Tool Calling (PTC) on the Claude API targets. With traditional tool calling, the application sends raw tool results back to the model, where they count as input. In the Claude Cookbook's PTC tutorial (November 24, 2025, `claude-sonnet-4-6`), the traditional run's input tokens rose from 2,473 to 51,744 once eight raw `get_expenses` results were returned.

With PTC, Claude writes code that calls the tools inside the Code Execution environment and removes irrelevant data before it reaches the model's context window, for example by grepping large, noisy files for key information. It also avoids a round-trip through the model for each tool invocation, which reduces latency across multiple calls.